**Our agent has no direct connection to one of the banking systems it needs. What are the options, and should we tackle the old systems first?**

Anthropic's "Building AI agents for financial services" gives two practical options when direct integration is missing: build custom connectors, typically through APIs or MCP approaches, or implement middleware, a layer that sits between systems and bridges the communication gap. On sequencing, Anthropic recommends that early agentic solutions integrate with modern platforms that have APIs and standard protocols. If a team decides it must connect to legacy systems, it will need to develop middleware that translates between those systems while maintaining transaction integrity and audit trails.